Instructors at a kite-surfing school want their booking assistant to report conditions at the beach. The developer's workaround asks Claude to print a phrase like "WEATHER: city" and catches it with a regular expression.

A user-defined tool in the Claude API is the proper fit. It needs three parts: a `name`, a `description`, and an `input_schema` written in JSON Schema.

```json
{
  "name": "get_weather",
  "description": "Get current weather for a location",
  "input_schema": {
    "type": "object",
    "properties": {
      "location": {
        "type": "string",
        "description": "City and state, e.g., San Francisco, CA"
      },
      "unit": {
        "type": "string",
        "enum": ["celsius", "fahrenheit"],
        "description": "Temperature unit"
      }
    },
    "required": ["location"]
  }
}
```

The schema is an object with two string properties. `location` is mandatory because it appears in `required`. `unit` is optional, and its `enum` limits it to `celsius` or `fahrenheit`.